A craft brewery upgraded its classic recipe project to the new projects experience on Claude Enterprise, then removed the new project with the Compliance API. Its developer assumed the older brewing conversations went too, yet one is still readable.

That is expected. Chats of an upgraded classic project can continue in sessions in the cloud, and Delete project can remove such a session without removing the chat. Get chat messages still returns the messages, but the chat can stop accepting new ones and can lose content that only the session held. Removing the chat takes a separate Delete chat call, which is permanent and needs `delete:compliance_user_data`:

```bash
curl --fail-with-body -sS -X DELETE \
  "https://api.anthropic.com/v1/compliance/apps/chats/claude_chat_01H5CWunD7RpVJ5bHa8RCkja" \
  -H "x-api-key: $ANTHROPIC_COMPLIANCE_ACCESS_KEY" \
  -H "anthropic-version: 2026-10-21"
```

Treat the delete as confirmed once the response's `type` is `claude_chat_deleted`.